**Q: For my approval prompt I print `JSON.stringify(ctx.input)`. Is that safe enough?**

Not by itself, because `JSON.stringify` leaves non-ASCII characters untouched. In a `confirm` callback for the Anthropic TypeScript SDK's beta browser toolset (`browser_toolset_20260801`), the model may be relaying page content, and the approver must read exactly what will run. Show `ctx.member`, the page and `ctx.input`, escaping every invisible character, including those in `ctx.tabURL`:

```ts
const escape = (ch: string) => `\\u{${ch.codePointAt(0)!.toString(16)}}`;
const shown = (value: unknown) => JSON.stringify(value, null, 2).replace(/[^\n -~]/gu, escape);
const page = ctx.tabURL ? shown(ctx.tabURL) : 'an unknown page';
return askUser(`Allow ${ctx.member} on ${page}?\n${shown(ctx.input)}`);
```

`askUser` stands for however you ask a person. The pattern escapes all non-ASCII characters.